**Q: Our Claude organization has Zero Data Retention. Can we still use Claude Tag in Slack?**

No. Claude Tag, the product that puts Claude in your team's Slack channels, stores channel memory and session transcripts, and Zero Data Retention (ZDR) doesn't permit that storage.

Two other configurations also rule it out. A customer-managed encryption (CMEK) policy doesn't allow Claude Tag, and neither does the HIPAA configuration for Claude Code (local mode) and Cowork (local mode). A Claude organization with any one of these three can't use Claude Tag, even if it's on a Team or Enterprise plan, the two plans where the product is otherwise available.